**Where in my stack should I hook in to record requests for a thinking-mismatch investigation? The message objects are easiest to reach.**

Hook in at the HTTP layer, where you see the request as it is really sent to the Claude API. The preserved-thinking check asks whether the conversation ahead of a replayed `thinking` block is unchanged, and one thing it catches is re-serialization: history that comes out different after your app stores it and writes it out again. A capture rebuilt from ORM rows or domain objects conceals that change, so your turns look consistent while the API keeps reporting mismatches. The convenient hook would leave you diffing a reconstruction, while the recorded HTTP requests contain the edit that you are trying to find.